`ANTHROPIC_API_KEY` should be unset before you script customer-owned storage on Amazon S3 for Enterprise Frontier Safeguards (EFS, beta). Those Admin API requests need an access token with the `org:admin` scope, held in `ANTHROPIC_AUTH_TOKEN`. If the API key variable is still defined next to it, the `ant` CLI sends the API key, and the Anthropic SDKs (Python, TypeScript, C#, Go, Java, PHP) do the same. Remove it from the environment first:

```bash
unset ANTHROPIC_API_KEY
```